**Worked examples: telling an owner what discovery found**

The discovery guide of the build-connector skill, part of Anthropic's small-business plugin, supplies two sample messages that show how Claude should report its search for a way to connect a business tool.

*Example one: a path exists.* Before building anything, Claude is to state the finding and what it means in time:

```
ServiceTrade isn't in the Claude connector directory, but it's on Zapier
with work-order searches that cover what you need.

One thing: at your volume this lands on Zapier's paid tier. Worth knowing
before we build.

Setup is about twenty minutes on your side. Want me to walk you through it?
```

The paid tier and the setup estimate reach the owner up front. The guide's formula is "Cost, effort, and blocker in three lines," which it holds is enough for a decision.

*Example two: genuinely nothing.* This is the guide's fifth and final case. It arises less often than it appears to, yet some older on-premise and vertical systems expose no external surface at all. The instruction is to admit it and offer what is left:

```
Straight answer: JobBoss on-premise has no API and isn't on Zapier. Nothing
clean here.

Two things that would work:
  - It can export to CSV manually. If you drop that file weekly, everything
    downstream works from it.
  - There's a scheduled report feature that emails a PDF. Messier to parse,
    but automatic.

The CSV is more reliable. Want to try that?
```

Here the message gives a plain refusal, two workarounds and a recommendation for the CSV. Screen-scraping is not among the offers. The guide's reasoning is that an honest no with a workaround serves the owner better than a fragile screen-scraping build they cannot maintain.